A client phones her financial planner after seeing a ticker symbol on a statement. She asks how Morningstar rates that fund and what scores lie behind the rating. The planner has the ticker and little else.

A ticker is enough for the `medalist-rating-analyzer` skill in the Morningstar plugin for Claude. This skill analyzes a fund's Morningstar Medalist Rating, and its coverage includes the pillar scores. It works from live Morningstar MCP data, the data that the plugin reaches through the Morningstar MCP server.

The skill is used when someone asks to rate, analyze or look up a specific fund, and the fund can be identified in three ways: by ticker, by name or by Morningstar ID. The planner gives Claude the ticker from the client's statement and asks for an analysis of that fund's Medalist Rating, including its pillar scores.